Kwame's chat bot posts Claude's answer after each automated code check. Some posts contain only a short follow-up about a finished test run, and the detailed analysis Claude gave earlier is gone.

His script runs Claude Code with `claude -p` and `--output-format json`, then reads the `result` field. When background work finishes and starts another turn, `result` holds only the last turn's text.

On Claude Code v2.1.353 or later, the JSON also has an `earlier_results` array, which lists Claude's answers from earlier turns as strings, oldest first. Kwame should post those strings in order and then `result`. His code must tolerate a missing field, because Claude Code includes `earlier_results` only when Claude answered in an earlier turn.